The Crustdata plugin for Claude offers two ways to look at job postings, which its marketplace listing groups under the heading "Job postings and hiring signals." One is a search of job listings by company, title, location and posting date. The other pulls the live openings of a given company.